Claude model access in Amazon Bedrock is something a user requests. The request is made inside the Amazon Bedrock console, and it is how a person obtains access to Anthropic's Claude models on that platform. A blog post linked from the Claude Help Center gives a step-by-step walkthrough of how to make the request in the console.